**Q: I assume I have to kick off my weekly report in Claude Cowork by hand each time. Correct?**

No. For recurring reports, Anthropic's Claude Cowork product guide recommends using scheduled tasks, which let Claude Cowork start the draft automatically. Its example is a weekly engineering update set to begin every Friday morning, so the draft is waiting when the manager arrives. The guide pairs this with a second tip about the template, the file whose structure the report follows (`~/Reports/weekly-template.md` in its example): build the template once and reuse it every week. The draft Claude Cowork produces matches that template's structure.